Resumable Messages has its own path for retrying a refused request on a different Claude model: the resumption token. That token yields the same credit as fallback credit, the Messages API beta that bills previously cached content at the read price on the second model. The two tokens aren't combined. A request with `resumption` turned on can't send `fallback_credit_token`, and its refusals hold `null` in both `fallback_credit_token` and `fallback_has_prefill_claim`.